# Briefing: The variance-analysis skill in Anthropic's finance plugin

**What it is.** Anthropic's GitHub repository anthropics/knowledge-work-plugins contains a finance plugin, designed primarily for Cowork (Anthropic's agentic desktop application) and also usable in Claude Code. One of its skills, `variance-analysis`, breaks a financial variance into its drivers and supplies narrative explanations and waterfall analysis. A variance is the gap between an actual figure and a comparison figure such as a budget or a prior period.

**When it applies.** The skill is intended for budget vs. actual analysis, period-over-period changes, revenue or expense variances, and variance commentary prepared for leadership. Its front matter gives this argument hint:

```
argument-hint: "<line item> <period> vs <comparison>"
```

**What it teaches.** Four decomposition techniques are set out: price/volume, rate/mix, headcount/compensation, and spend category.

**Which variances get attention.** Materiality thresholds determine which variances require investigation and a written explanation. The skill bases them on four factors:

1. Financial statement materiality, typically 1-5% of a key benchmark such as revenue, total assets or net income.
2. Line item size, since larger items warrant lower percentage thresholds.
3. Volatility, since more volatile items may need higher thresholds to avoid noise.
4. Management attention, framed as the question "What level of variance would change a decision?"

**Limits.** The skill states that it assists with variance analysis workflows but does not provide financial advice. It also says that qualified financial professionals should review all analyses before they are used in reporting.